**Must I fetch every customer's user profile one by one to see who is in trouble with Anthropic? We have a big customer base.**

One filtered listing covers it. List your Claude Platform user profiles and send both filter values:

```
enforcement_status[]=restricted
enforcement_status[]=banned
```

Together they select every profile with an open enforcement action, meaning a restriction or a ban that Anthropic placed on the profile. You need both because a profile with an open ban reports `banned` rather than `restricted`. Be careful when you compare results between runs. A profile that was listed before and is missing now has two possible explanations: it shows no open action anymore, or it was deleted. Its absence alone doesn't tell you which.